For a Claude Managed Agents session to reach an MCP server under the agent's own identity, it has to reference a vault when it is created. Four steps come before that one. The vault must exist, which in the Python SDK means:

```python
vault = client.beta.vaults.create(display_name="Service accounts")
```

Next, a `wag` credential goes into the vault identified by `vault.id`. Its response supplies an issuer URL for your organization, which you copy and then register with the server's authorization server. These five steps set up workload authorization grants, a Claude API beta available by request.